**Worked example: sizing `max_tokens` for three workloads on Claude Sonnet 5.6**

A team runs three Messages API services on Claude Sonnet 4.6: a coding agent with `max_tokens` of 8,192, a ticket classifier with 256, and a support chat with 1,024. None of their requests include a `thinking` field, so on Claude Sonnet 4.6 they run with no thinking. The same is true of Claude Sonnet 4.5, Claude Sonnet 4, and Claude Haiku 4.5.

On Claude Sonnet 5.6 an omitted `thinking` field means the request runs with thinking, and the API raises no error to flag the difference. Thinking takes time and consumes output tokens, so each limit needs more room. The team sets effort, the `output_config` value that governs how much the model thinks, to `low` and applies the allowance for each use case.

| Service | Old limit | Add about | New limit | Recommendation |
| --- | --- | --- | --- | --- |
| Coding agent | 8,192 | 16,000 | 24,192 | Move |
| Classifier | 256 | 1,024 | 1,280 | Move |
| Support chat | 1,024 | 1,024 | 2,048 | Test first |

The 16,000 allowance covers coding, agents, and documents. Classifiers get about 1,024, as do chat and support.

Two results call for follow-up. The agent's 24,192 is above 21,333, and past that figure the SDK requires streaming, so the agent must now stream its responses. The classifier and the chat stay well below the threshold. For the chat, the concern is timing: replies on Claude Sonnet 5.6 can start later, so the team tests it before switching.